**Is one field enough to filter CMEK check errors?**

*To hide the expected access-denied errors from Anthropic's key checks, I filter CloudTrail on `requestParameters.encryptionContext.associatedData` equal to `Y21lay12YWxpZGF0aW9u`. That string looks distinctive, so surely one condition covers it?*

One condition falls short, because any caller can set that value. A filter built on it alone could also hide denied calls that didn't come from Anthropic. On Claude Platform and Claude Enterprise, the filter for the expected errors from customer-managed encryption key (CMEK) checks needs two more matches. Require `userIdentity.accountId` to equal `915198916910`, and require `resources.ARN` to equal your key's ARN, in the form `arn:aws:kms:<REGION>:<AWS_ACCOUNT_ID>:key/<KEY_ID>`. Keep your existing condition and exclude an event only when all three values match.